`github_repository` resources in Claude Managed Agents (beta) are attached for the lifetime of the session. The set of repos given in `resources` at session creation is the set the agent works with until that session ends. To change which repositories are mounted, whether to add one, drop one or swap one for another, create a new session with the desired list.